# Four endings of a streamed turn, and what the Python tool runner expects for each

When the beta tool runner in the `anthropic` Python SDK runs with `stream=True`, each turn's `get_final_message()` carries a `stop_reason`. An application that keeps its own copy of the conversation, so that it can start a replacement runner later, has to treat the endings differently.

**`tool_use`: the turn continues.** Claude has asked for a tool. After storing the assistant turn, store the result of `runner.generate_tool_call_response()`, which is the matching `tool_result` user turn. Leaving it out breaks the copy, because the Claude API will not accept a history where a continued turn has the request and not the result.

**`pause_turn`: the turn continues without a result.** A server-side tool reached its iteration limit. No `tool_result` turn exists here, so append the response only when it is not `None`. Whether the runner resumes the pause depends on the SDK version: `anthropic` 1.1.0 and later resume it automatically, and earlier releases do not.

**Truncated text: the run is over.** An answer that was cut off mid-text needs no separate recovery path in the runner. It is the final message.

**Anything else: stop at once.** On every stop reason other than `tool_use` and `pause_turn`, end the loop immediately and do not call `generate_tool_call_response()`. The name suggests a formatting step, but the method executes the tools. This matters with `max_tokens` when eager input streaming is on, since the SDK's tolerant parser returns a partial object for a truncated tool input.

```python
if message.stop_reason not in ("tool_use", "pause_turn"):
    break  # no tool execution for this turn
```